How long does a cache last, what invalidates it, and what should a developer know when several Claude API requests are sent concurrently? These questions all concern prompt caching, the feature configured through `cache_control`. A fourth question is what pre-warming rejects, since pre-warming is supported but doesn't accept everything. Anthropic's page `https://platform.claude.com/docs/en/build-with-claude/prompt-caching.md` treats each of these and sets out the pricing benefits that caching brings.